An owner behind on estimated taxes faces two decisions, what to pay on the overdue quarter and what to pay at the next scheduled date, and each needs its own figure on its own line. The overdue item should also be identified by amount and date, not hinted at with a vague warning, as in "Q2 was due June 16 and I don't see a payment against it." Claude receives both of these instructions from the tax-season-organizer skill, which belongs to Anthropic's small-business plugin.